# Reference: modes and session start in Claude Desktop v6.28899.2

Code sessions in Claude Desktop run in a mode such as Plan, Manual, Accept edits, Auto or Bypass permissions. The release of 2026-11-19, v6.28899.2, adjusted how some modes behaved and what a session started with.

| Area | Change in v6.28899.2 |
|---|---|
| Plan mode, local Code sessions | With `allowedWorkspaceFolders` set, Claude gained read access to plans in Claude Code's `plans` folder, plus write access in Plan mode, although the folder isn't among those listed. |
| Auto mode, Code | Allow rules that run any package were ignored, and the safety check made the decision. |
| SSH sessions at launch | Sessions saved in Auto, Accept edits or Bypass permissions that had moved to Plan or Manual while the app was closed remained there. |
| Environment, Code | Sessions began without environment variables able to change how Claude Code loads. |
| Auto mode, Cowork | A stopped step read "Blocked" when collapsed. |

**Package rules.** The Auto mode change covered five commands: `pnpm dlx`, `npm exec`, `yarn dlx`, `bun x` and `pnpx`. A wildcard rule like `Bash(pnpm dlx *)` lost its effect in Auto mode, while `Bash(pnpm dlx cowsay:*)` continued to work because it identifies the package.

**Saved variables.** Anyone who had saved one of the affected variables found it named in the environment editor, along with where to move it.

**Blocked steps.** In Cowork, the line above a group of steps counted the blocked ones. Opening a blocked file step or agent step revealed the reason it had been stopped.